**`req.rawBody` in Zoom webhook signature checks**

`req.rawBody` is the preferred input for the request body in the signature verification example of the partner-built Zoom plugin for Claude. The plugin's webhook verification reference recommends the raw body bytes captured by your web framework, to avoid JSON re-serialization mismatches when checking a Zoom webhook signature. If `req.rawBody` is present, the example converts it to a UTF-8 string. Otherwise it falls back to `JSON.stringify(req.body)`:

```javascript
const body = req.rawBody ? req.rawBody.toString('utf8') : JSON.stringify(req.body);
```